A mobile team's API developer is moving his TypeScript service from a secret key to Microsoft sign-in for its Claude calls on Azure. He tried importing the credential helpers from Anthropic's package alongside the client, and he is now unsure where they really live.

For Azure AD (Microsoft Entra) authentication, the Anthropic SDK for Microsoft Foundry (`@anthropic-ai/foundry-sdk`) works with two helpers from a separate package, `@azure/identity`. `DefaultAzureCredential` creates the credential, and `getBearerTokenProvider` combines that credential with a scope to make the token provider. The file needs two import lines:

```ts
import { AnthropicFoundry } from '@anthropic-ai/foundry-sdk';
import { getBearerTokenProvider, DefaultAzureCredential } from '@azure/identity';

const credential = new DefaultAzureCredential();
const scope = 'https://ai.azure.com/.default';
const azureADTokenProvider = getBearerTokenProvider(credential, scope);
```

He then passes `azureADTokenProvider` to the `AnthropicFoundry` constructor, together with `resource`, his Foundry resource name.